**Code review: a tool definition and its dispatcher (Claude API, Python)**

The submitted draft adds order cancellation to a support chatbot modelled on the Claude Cookbook customer service agent recipe (April 3, 2024, `claude-opus-5-5`).

```python
{
    "name": "cancel_order",
    "description": "Cancel",
    "input_schema": {"properties": {"order_id": {"type": "string"}}},
}
```

**Structure.** The three top-level keys are right: `name`, `description` and `input_schema`. The schema falls short of the recipe's shape, though. It lacks `"type": "object"`, a description for the parameter, and the `required` list.

**Description.** One word is too thin. The recipe's descriptions each say what the tool does and then what it returns.

```python
{
    "name": "cancel_order",
    "description": "Cancels an order based on the provided order ID. Returns a confirmation message if the cancellation is successful.",
    "input_schema": {
        "type": "object",
        "properties": {
            "order_id": {
                "type": "string",
                "description": "The unique identifier for the order to be cancelled.",
            }
        },
        "required": ["order_id"],
    },
}
```

**Consistency.** The sibling tools follow the same pattern. `get_customer_info` requires the string `customer_id` and gives back name, email and phone number. `get_order_details` requires the string `order_id` and gives back order ID, product name, quantity, price and status.

**Routing.** These are client-side tools, so a definition alone runs nothing. The dispatcher, the function that maps a requested tool name to Python code, needs a branch for the new tool:

```python
def process_tool_call(tool_name, tool_input):
    if tool_name == "get_customer_info":
        return get_customer_info(tool_input["customer_id"])
    elif tool_name == "get_order_details":
        return get_order_details(tool_input["order_id"])
    elif tool_name == "cancel_order":
        return cancel_order(tool_input["order_id"])
```

Each branch pulls its argument from the input dictionary under the property name declared in the schema.